**We never configured retention on our Compose stack. What limit are we running with, and how would we extend it?**

You have the default, which is 7 days. In self-hosted Claude Managed Agents on Docker Compose, a session's `/workspace` volume can be deleted once it is past that idle limit. To use a different limit, set `CMA_SANDBOX_WORKSPACE_KEEP` in the `.env` file.

Pausing an agent isn't a substitute for changing the setting. Idle time can keep counting during the pause, and the next check after you unpause, hourly or at a restart, can delete a volume that is over the limit. This variable belongs to Docker Compose. Kubernetes installs use `dispatcher.retentionDays` instead.